A paralegal receives a client's materials in a jumble: a PDF agreement, a Word memo, a PowerPoint pitch, an Excel budget, several saved emails and a few scanned pages. He wonders whether a single tool can read all of them and hand back text in a form an agent can use.

Unstructured Transform, a plugin in the Claude marketplace, is listed as covering this mix. According to its marketplace listing, it accepts PDF, Word, PowerPoint, Excel, HTML, email, scanned images and about 70 other formats. He points it at a file, and it returns the content in one of four forms: Markdown, element-level JSON, HTML or plain text. The listing describes this output as something an agent can act on immediately. Every file type in his pile appears among the named inputs.